Deleting a Claude Code worktree on Windows can destroy files beyond the ones you meant to remove. The risk exists when the worktree, a separate git checkout used by a session, holds an NTFS junction pointing at another folder: with an older Git, `git worktree remove <path>` can wipe the files in that target folder as well. Avoid the loss by upgrading before you run the command. The release you need is Git for Windows 2.54 or later.